**Q: Our self-hosted Claude Managed Agents config for Bedrock has no `inference.region` and runs happily. Can the `vertex` copy skip it too?**

It can't. `inference.region` (`CMA_INFERENCE__REGION`) has no default, and the two providers treat its absence differently. With `bedrock`, the server uses whichever Region the AWS SDK's default chain finds, which is why your current setup works. With `vertex`, the setting is required, and its value is a location in Google Cloud's Agent Platform rather than an AWS Region.

Look at the project as well while you edit the `vertex` file. `inference.project_id` (`CMA_INFERENCE__PROJECT_ID`) names the Google Cloud project that calls are made in. You may omit it only if the Google credential itself names a project; otherwise it is required.